Claude Code 2.1.273 made connection and login errors more specific. In-session SSL certificate and proxy connection errors were improved to name the error code and what to fix, such as `NODE_EXTRA_CA_CERTS` for an untrusted corporate CA (certificate authority). The error that appears when a cloud session can't be created because the user's Claude login expired or was revoked was also improved, and it tells the user to run `/login`.